**Installing the Anthropic TypeScript SDK for OpenTelemetry**

`@anthropic-ai/sdk` is the npm package of the Anthropic TypeScript SDK. For OpenTelemetry tracing, install it at the latest version:

```bash
npm install @anthropic-ai/sdk@latest
```

When the application doesn't use the OpenTelemetry SDK yet, four further packages install it with a console exporter, which prints spans (records of traced operations) to the console:

```bash
npm install @opentelemetry/api @opentelemetry/sdk-trace @opentelemetry/context-async-hooks @opentelemetry/core
```